**The Ticket Tailor plugin and its event tools**

Ticket Tailor is one of the plugins listed in the Claude marketplace, at claude.com/marketplace/plugins/ticket-tailor, where it can be added to Claude. Its tagline reads "Event platform for managing tickets, orders & more". The plugin is meant for event organisers, and it gives them tools to interact with a Ticket Tailor box office account. According to the listing, it covers nearly every aspect of event ticketing, starting with event creation and ticket issuing and extending to the management of orders, discounts, products and more.

The listing names its tools individually. Each name begins with the kind of object it concerns and ends with an action such as create, update, delete or get. Three kinds of object relate to events themselves: the event, the event series and the event occurrence.

For events, the listing shows `event_by_id_get`.

For event series, the listed tools include four names:

- `event_series_create`
- `event_series_get`
- `event_series_by_id_get`
- `event_series_delete`

Event occurrences have five listed tools:

- `event_occurrence_create`
- `event_occurrence_update`
- `event_occurrence_delete`
- `event_occurrence_by_id_get`
- `event_occurrences_get`

A detail of spelling matters when reading these names. The occurrence tools use the singular "occurrence" in four cases and the plural "occurrences" in `event_occurrences_get`. Events, series and occurrences each have a tool whose name ends in `_by_id_get`.